An immunologist wrote a cover letter herself and only asked Claude to cut it to half its length. Since the ideas were hers, she figures she can send the shorter version unread.

Claude Academy's AI Fluency for Scientists (beta) course gives three rules for writing with AI, and the second covers her case.

1. You are accountable. Your name is on the message, so every claim in it is yours to defend.
2. Read everything before you send it. That includes anything Claude drafted, shortened or rephrased.
3. Work in pieces and in rounds. Start with the structure, then work on each piece, then on the whole thing, and give feedback every time.

Shortening is named explicitly in the second rule, so the course would have her read the condensed letter in full before it goes to the editor.